"Copy the files that you need" is the step that saves sessions' `/workspace` files in self-hosted Claude Managed Agents, producing one `.tar` file for each session. It serves two operations, and the sessions at risk differ between them.

- In a database restore, the sessions at risk are the ones created since the backup.
- In a redeploy of release 0.16.x or earlier, they are all sessions that ran after the upgrade, no matter when they were created.